**Q: Five rounds of one-word prompt tweaks on my Claude app, and the score just wobbles. What am I doing wrong?**

A: Your changes are probably too small for the eval to see. An eval score has a noise floor, the range within which a difference can be chance. If the best possible gain from a change sits inside that floor, your decision to keep or revert it is made largely by luck. A string of such changes spends full eval passes and teaches you nothing. When hill-climbing, meaning editing a Claude-powered app and re-running a fixed eval each round, ask before each run whether the change's best case could clear the noise.